A research software developer does most of her work in a terminal with a coding agent, and she would like the scientific add-ons her lab colleagues use to be available there, so that she doesn't have to switch windows.

Her agent is Claude Code and the add-ons are Claude Science plugins. These plugins don't work in Claude Code yet. Claude Science (beta) can be used in two places: in chats in Claude on the web, and in chats in the Claude desktop app. For work that needs the plugins, she opens a chat in one of those.

Claude Science needs a Pro, Max, Ultra, Team, or Enterprise plan, and it isn't available to some Team and Enterprise organizations yet. She can check claude.ai/science to see whether it is available to her.